While reading traffic logs for a board-game rules assistant, a developer remembers why some long sessions used to show one more outgoing call: the SDK was asking Claude to sum up the conversation so far. They want the same shrinking without that additional trip.

Server-side compaction provides it. Compaction means summarizing the conversation, and the server-side kind does so inside the Claude API rather than through an extra request from the client.

It is also the replacement for the old approach. Client-side compaction in the tool runner (`client.beta.messages.toolRunner` in TypeScript, `client.beta.messages.tool_runner` in Ruby) is removed from both SDKs in the upgrade to API version `2026-10-21`. To compact at a token threshold, give the runner the beta `compact-2026-01-12` in `betas` and a `compact_20260112` edit in `context_management`. The edit's `input_tokens` trigger must be 50,000 tokens or more.